A hotel lobby kiosk answers guests' weather questions. Its developer needs one Python loop that asks, prints the reply, serves lookups from a local function and knows when to quit.

In Claude Managed Agents (beta), that loop reads the session's event stream. It opens the stream, sends the `user.message` inside the `with` block, then iterates:

```python
with client.beta.sessions.events.stream(session.id) as stream:
    client.beta.sessions.events.send(
        session.id,
        events=[{"type": "user.message",
                 "content": [{"type": "text", "text": "What's the weather in Tokyo?"}]}],
    )
    for event in stream:
        match event.type:
            case "agent.message":
                print("".join(
                    block.text for block in event.content if block.type == "text"
                ))
            case "agent.custom_tool_use":
                result = get_weather(**event.input)
                client.beta.sessions.events.send(
                    session.id,
                    events=[{"type": "user.custom_tool_result",
                             "custom_tool_use_id": event.id,
                             "content": [{"type": "text", "text": result}]}],
                )
            case "session.status_idle":
                if event.stop_reason and event.stop_reason.type == "end_turn":
                    break
```

On `agent.message`, the kiosk prints the text blocks in `event.content`. On `agent.custom_tool_use`, it runs the local `get_weather` function and returns the result. An idle event alone does not end this loop: it breaks only when `stop_reason` is present and its `type` is `end_turn`.